In January 2027, a finance officer wants Claude for Government cost estimates for October through December 2026 and plans one request for the whole quarter.

The Analytics API (beta) needs that split up, because `ending_at` can be at most 31 days after `starting_at`. One request per month works. For October:

```
starting_at=2026-10-01T00:00:00Z&ending_at=2026-11-01T00:00:00Z
```

`starting_at` is required. It is an RFC 3339 timestamp with a UTC offset, and it can't be before July 1, 2026, or more than 365 days ago. `ending_at` is exclusive, so `2026-11-01T00:00:00Z` ends the range after October 31. When `ending_at` is left out, the range ends at the current time or 31 days after `starting_at`, whichever is earlier. If the officer also wants daily or hourly rows through `time_bucket_width`, `ending_at` becomes required.